**Q: I belong to two Claude Console organizations, my employer's and a side project's. How does the `ant` CLI know which one I mean?**

You tell it when you first sign in. Run this on your own computer:

```bash
ant auth login
```

Your browser opens. On the first sign-in, you select an organization, a choice that applies if you belong to more than one, and then you select a workspace. The CLI stores an access token on your computer for the workspace you picked. That token is short-lived, covers that one workspace, and acts as you when your code calls the Claude API. You can switch workspaces or organizations later through the CLI's authentication options.